**Making the Apps tab work when the MCP Inspector runs in Docker**

Viewing an MCP App (a Model Context Protocol tool with a UI widget) in the **Apps** tab of a containerized MCP Inspector takes more than the web port `6274`. The browser receives the port numbers used inside the container, so the extra ports cannot be remapped: inside and outside numbers must match. The sandbox port to publish is `6275`, and an app declaring `_meta.ui.domain` also needs `6278`, each with the `127.0.0.1:` prefix:

```bash
docker run --rm -p 127.0.0.1:6274:6274 -p 127.0.0.1:6275:6275 \
  -p 127.0.0.1:6278:6278 ghcr.io/modelcontextprotocol/inspector
```